`canUseTool` is the server-side callback that connects Claude's questions to the user in the Claude Agent SDK's AskUserQuestion HTML previews demo, written in TypeScript. It intercepts calls to `AskUserQuestion`, the clarifying-question tool, forwards the question to the browser, and awaits the user's pick. Once the answer is in, the callback returns this object:

```ts
{ behavior: "allow", updatedInput: { questions, answers } }
```